# Anatomy of a Messages API exchange over HTTP

The Messages API is the Claude API endpoint that accepts conversation messages and returns Claude's reply. A call is a `POST` to `https://api.anthropic.com/v1/messages` carrying three headers and a JSON body.

Two headers stay fixed in the requests described here: `content-type: application/json` and `anthropic-version: 2026-10-21`. The third carries the credential, and its form depends on how you authenticated:

| Credential | Header |
|---|---|
| API key | `x-api-key: $ANTHROPIC_API_KEY` |
| Sign-in with the `ant` CLI | `Authorization: Bearer $(ant auth print-credentials --access-token)` |

In the second row, the shell runs `ant`, Claude Platform's command-line tool, to print the access token from your sign-in, and that token travels as a bearer token where `x-api-key` would otherwise go.

The body names a model, sets `max_tokens`, and lists messages:

```json
{
  "model": "claude-opus-5-6",
  "max_tokens": 1000,
  "messages": [
    {"role": "user", "content": "Explain photosynthesis in two sentences."}
  ]
}
```

The response is also JSON. It identifies itself with `model`, an `id` such as `msg_013mHbppMPd2PrVJzGMZPt2D`, `type` set to `"message"`, and `role` set to `"assistant"`. The answer sits in `content`, which is an array of blocks and not a single string; a text block looks like `{"type": "text", "text": "..."}`. Three fields concern stopping: `stop_reason` (for example `"end_turn"`), `stop_sequence`, and `stop_details`, and the last two can be `null`. Token counts arrive in `usage`, an object holding `input_tokens` and `output_tokens`.